A legal operations manager at a manufacturing company has noticed that her attorneys already work in Claude all day, and they also pay for a separate legal research subscription. She wants to know whether that research can happen inside Claude itself.

If the subscription is CoCounsel Legal, it can. The CoCounsel Legal plugin brings Westlaw Deep Research into Claude, and it is for CoCounsel Legal subscribers. Deep Research runs jurisdiction-specific legal research and returns fully cited reports.

She can find the plugin in Anthropic's claude-for-legal repository on GitHub, a collection of reference agents, skills and data connectors for legal workflows. It is an external plugin, kept at `external_plugins/cocounsel-legal`. The repository's README describes every output from its plugins as a draft for attorney review, not legal advice.